Noah wrote careful checks that stop his build agent from touching files outside one folder. After he set the agent to run without prompts, the checks went quiet, and the app printed a warning beginning `canUseTool will not be invoked: permissionMode 'bypassPermissions'`.

This is the `CLAUDE_SDK_CAN_USE_TOOL_SHADOWED` warning of the TypeScript Claude Agent SDK, and that opening text identifies this option as the cause:

```typescript
permissionMode: 'bypassPermissions'
```

His checks live in the `canUseTool` callback, the last step of permission evaluation. The mode approves calls at an earlier step, so those calls never reach the callback.

To keep the mode and still check the approved calls, Noah puts the callback's checks in a `PreToolUse` hook, which runs for those calls too. Hooks are the first step of evaluation and can deny a call outright.